Tracking an MCP Working Group's work means recording each item (for example "SEP-XXX: Name"), whether it is in Draft, Review or Approved status, its target date and its champion, along with measurable outcomes that define success. An Interest Group has no formal deliverables to track and may instead note what it is discussing or plans to produce, such as recommendations or problem statements. SEP-2149, the Final Model Context Protocol process proposal created 2025-01-15, collects the Active Work Items table and Success Criteria under the charter heading "Deliverables & Success Metrics".